**Q: I just want to send a small patch to Anthropic's Rust SDK. Do I really need to sign something, and isn't that paperwork only there to protect Anthropic?**

A signature is required, but the agreement does not present itself as one-sided. The Individual Contributor License Agreement v2.2 for the Anthropic SDK for Rust says that Anthropic, PBC must have a signed Contributor License Agreement (CLA) on file from each Contributor. Its stated purpose is to clarify the intellectual property license granted with Contributions from any person or entity. On who benefits, the document says it "is for your protection as a Contributor as well as the protection of the Company and its users," where the Company means Anthropic, PBC.